A wedding photographer keeps her contracts, shot lists and client notes in Dropbox, and she drafts her client emails with Claude. Every job has her jumping between windows: one to find last season's contract, another to write the new text, then back again to store it and make a link for the couple.

The Dropbox connector for Claude, listed in the Claude marketplace, addresses this. It connects her Dropbox files directly to Claude, so she can search them, organize them, save generated content and create sharing links without switching tools. She sets it up from the marketplace listing with the "Add to Claude" button. After that, finding a file falls to the `search` tool, tidying to tools such as `create_folder` and `move`, saving a draft to `create_file`, and making a link to `create_shared_link`.